**The helper tool my launcher calls works fine when I test the script in my terminal, but it isn't found when Claude Code runs the launcher. What's different?**

The likely difference is `PATH`. When Claude Code runs the launcher you set in `CLAUDE_CODE_PROCESS_WRAPPER` (v2.1.208 or later, ignored on Windows), the script can start with a `PATH` that lacks the directories your shell profile adds. A bare program name that resolves in your terminal may therefore not resolve there.

Call every other program by its absolute path. In this script, `/opt/corp/helper` is a placeholder for your tool:

```bash
#!/bin/sh
/opt/corp/helper
exec "$@"
```